**I added Sentry to Claude Code and `claude mcp list` says "! Needs authentication". Did I use the wrong command? I assumed login-protected servers needed a special flag.**

You did nothing wrong, and no extra flag is needed. An MCP (Model Context Protocol) server protected by OAuth is added to Claude Code with the same command as any other hosted server:

```bash
claude mcp add --transport http sentry https://mcp.sentry.dev/mcp
```

Right after that, `claude mcp list` reports `! Needs authentication` for `sentry`. That status is expected: the entry is registered, but you haven't signed in to Sentry in your browser yet. Start a Claude Code session, run `/mcp`, select `sentry`, and choose `Authenticate` to complete the sign-in.